**GitHub refuses a new cloud session**

*Q: New cloud session, GitHub won't let it into my repo. Where do I start?*

A: Start with the "See how to fix" button. In the Claude Code 2.1.359 release (January 5, 2027), Claude Code on the web added this button for when GitHub refuses a new cloud session access to its repository. Selecting it opens a check of your GitHub access in settings. The button leads you to that check; it's described as a way to see how to fix the problem, so review what the check shows about your access. It applies to the situation you're in: a cloud session that is new and a repository that GitHub has declined to open to it.